**Output fields dropped when a hook answers an MCP input request**

A hook author who answers an MCP server's mid-task request for input in Claude Code might add extra fields beside the `action`, such as an explanation or a message. Three such fields are thrown away regardless of whether the hook accepts, declines, or cancels. For hooks on the `Elicitation` event, the JSON output fields that Claude Code drops are `continue`, `reason`, and `systemMessage`.